**How to write the opening request for a program design toolkit in Claude**

A program design toolkit is an Excel workbook holding the planning documents for a program such as job training. These steps prepare a request that Claude can turn into one in a chat.

1. **Raise the effort level.** In Claude's model menu, select a higher effort level before sending the prompt. The higher setting helps Claude plan the structure, consider implementation challenges and test the logic connections before it builds the workbook, which leads to a more sophisticated framework.

2. **Supply the Theory of Change.** This context is required. A Theory of Change explains how a program's actions lead to its results. Share your model, or documentation that covers inputs, outputs, immediate outcomes and goals. One convenient form is: "If we do X → then Y happens → leading to Z impact".

3. **Describe the program.** State who the program serves, how many participants it takes each year, how it is structured and which outcomes it targets.

4. **List the components.** Ask for a program description with mission and goals, a logic model (inputs → activities → outputs → outcomes), a SWOT analysis with recommendations, an evaluation framework with indicators and data collection methods, resource planning for staffing and budget, and an executive dashboard.

5. **Set the design standard.** The prompt can also say how the workbook should look, for example:

```
Make this consulting-grade with premium formatting, sophisticated design, and advanced Excel features. Use a professional color scheme—avoid default Excel colors.
```